An MCP server running in the same namespace as a Claude Enterprise MCP tunnel's Helm release is covered by a default rule in the chart's egress policy, which allows pods there. That rule lasts only until you list a server yourself. From then on, every MCP server needs an entry, wherever it runs. Select one by address with `{cidr: 10.0.12.7/32, port: 9000}`, or by labels with `{labels: {app: docs-mcp}, namespace: docs, port: 8080}`. These entries go in `networkPolicy.egress.mcpServers` in `values.yaml`.